**The Bootstrap config URL card in Claude Desktop**

The **Bootstrap config URL** card, in the **Source** section of Claude Desktop's configuration window, is where an admin tests a bootstrap server that uses a separate identity provider (PKCE). A bootstrap server is an HTTPS endpoint that returns each user's configuration as JSON. Clicking **Sign in** tests the values typed into the card, and after authentication the card lists the keys the server supplied. **Export** then offers the format that the organization's MDM expects, such as `.mobileconfig` or `.reg`. ADMX works differently: the template holds no values, so the admin enters them in the management console.